**Two strings and one array: headers for fetching a deployment run**

When a client requests the record of one Managed Agents deployment execution from the Claude API, it can attach up to three listed optional headers. Two of them carry plain strings, namely `anthropic-version` and `anthropic-workspace-id`. The third, `anthropic-beta`, carries an array whose items have the AnthropicBeta type. These are the headers defined for the beta endpoint Get Deployment Run, at `GET /v1/deployment_runs/{deployment_run_id}`.